**Manage App Access**, under **Security > Access and data control > API controls** in the Google Admin console, is where an administrator with the **Service Settings** privilege allows the Claude Console for Claude Models on Google Cloud (Anthropic managed). Under **Configured apps**, click **Configure new app** and search for this client ID:

```text
713353885684-ipfv4m15r2hpjl35kb76napu1lghk3mc.apps.googleusercontent.com
```

Click the app in the results, choose a **Scope** and an **Access to Google data** option, review the settings, and click **Finish**. Changes can take up to 24 hours to take effect.